**Five questions about waiting on a dream**

In Claude Managed Agents, a dream (research preview on the Claude API) is an asynchronous job that reads a memory store and past session transcripts and writes a separate, reorganized memory store.

*How long does it take?* Typically minutes to a few hours. The number of input transcripts drives the duration.

*How do I learn that it finished?* Retrieve it by ID at intervals. With the Python SDK, where `dream` is the object returned at creation:

```python
while dream.status in ("pending", "running"):
    time.sleep(10)
    dream = client.beta.dreams.retrieve(dream.id)
    print(f"status={dream.status} input_tokens={dream.usage.input_tokens}")
```

*Why does the loop test those two values?* They are the only non-terminal ones. `pending` means the dream was created and is queued, and `running` means the pipeline is processing while `usage` updates. The loop exits on `completed` (success, with the new memory store in `outputs`), `failed` (the run ended with an error) or `canceled`. Leaving the loop therefore does not prove success, so check which status you got.

*Can I see more than a status and a token count?* Yes. After the dream enters `running`, `session_id` identifies the underlying session that executes the pipeline. Streaming that session's events shows, in real time, what the dream is reading and writing. At a terminal state the session is archived rather than deleted, so its transcript can still be read later.

*Is the last token count printed by the loop final?* It may not be if the dream was canceled. In-flight work winds down after a cancellation, and the `usage` fields might change for a few more seconds. Keep retrieving the dream until the numbers stop moving.